A new copywriter at a furniture retailer has read a list of adjectives describing the company's voice and still can't picture a good piece of writing. She wants whole samples, good and bad, with notes.

Guidelines built from the template in Tribe AI's Brand Voice plugin for Claude Cowork include a "Content Examples" section in two parts. "Excellent Examples" holds full examples annotated with what makes them on-brand. "Examples to Avoid" holds full examples annotated with what is off-brand and how to fix it.

```markdown
### Excellent Examples
[Full example with annotation explaining what makes it on-brand]

### Examples to Avoid
[Full example with annotation explaining what's off-brand and how to fix it]
```

The template's usage notes add a condition: "All examples must have source attribution". She can therefore see where each sample came from.